**Merging two teams' site lists for one agent**

*Two teams each sent me about 40 sites for our Claude Managed Agents `web_fetch` allow-list, with some overlap. Can I concatenate them?*

Deduplicate first, then count. An `allowed_domains` or `blocked_domains` list for `web_search` or `web_fetch` must contain between 1 and 64 domains, each from 1 to 255 characters long, and a domain repeated within the same list is rejected. Raw concatenation gives you roughly 80 entries plus duplicates, so it fails on both counts with a 400 `invalid_request_error`.

If more than 64 remain after deduplication, look for subdomains that share a parent. An entry covers itself and its subdomains, so `example.com` can replace both `docs.example.com` and `api.example.com`, provided you want the whole domain reachable. Each tool carries its own list, and the limits apply per list.